# Design note: tools that arrive after a conversation starts

An agent built on the Claude beta Messages API does not have to present every tool at the outset. Two mechanisms bring a tool in later, and they differ in what triggers it.

## Deferred loading through tool search

A custom tool definition accepts an optional boolean, `defer_loading`. When it is true, the tool is left out of the initial system prompt and is loaded only when tool search returns it via `tool_reference`. The trigger is a search result.

```json
{
  "name": "export_report",
  "description": "Exports one saved report by its ID.",
  "input_schema": {"type": "object", "properties": {"report_id": {"type": "string"}}},
  "defer_loading": true
}
```

## A directive at a position in the conversation

A `tool_addition` block makes a tool available mid-conversation, and the model is offered the tool from that point onward. Here the trigger is the block's position. Its `tool` field refers to a tool or MCP toolset declared in the request's `tools`. The `inline-tools-2026-09-15` beta widens this to tools defined earlier in `messages` and to inline `tool_definition` objects, with an inline `mcp_toolset` also requiring `mcp-client-2026-09-15` or a later MCP beta.

## Interaction with compaction

Compaction summarizes previous context in a `compaction` block, and the compacted range may include changes to the tool set. The server returns those on the block in the optional `tool_changes` array. Starting from the request's `tools`, its `tool_addition` and `tool_removal` entries produce the tool set in effect when the range ended. The agent's history store should therefore keep `tool_changes` attached to its block and send it back without edits.